**Checking a connector before the whole office gets it**

Last quarter Ravi rolled out a connector with a typo in its address and learned about it from a flood of help-desk tickets. This time he is adding a project-planning server to Claude Desktop on 3P and wants to catch mistakes first.

For a managed MCP server, meaning a connector that an administrator deploys to users' devices, the check has two parts. First, Ravi opens the in-app configuration window and clicks **Test this connection**. It shows him either the server's tools or the error that the server returns. Second, after he saves or deploys the configuration, he opens Claude Desktop and confirms that the server connects there. A remote server that has never connected, for instance one awaiting a sign-in, can be on the **Plugins** page.